**Q: I run a small advisory practice and we keep client assets at Schwab. A colleague said there's a way to get our Schwab data into Claude. What is that?**

It is the Schwab Advisor Services connector, listed in the Claude marketplace. Advisors who custody with Schwab Advisor Services can use it to connect Schwab Advisor Center® information to Claude. Two limits define who it serves: it is for advisors with that custody relationship, and Schwab's listing marks it "For professional use only." Access through the connector is read-only, and the firm has to be activated first, which requires approval from a firm principal.